`agent_sdk.py` and `mcp_server.py` are the two plumbing modules of `commerce_common` in anthropics/commerce-agents, and each needs a dependency. `agent_sdk.py` has the SDK runtimes' shared plumbing and its `round_closes_turn` hook, and it needs `claude-agent-sdk`. `mcp_server.py` has what the MCP (Model Context Protocol) servers share and needs `mcp`. It contains `registrar`, which leaves out switched-off tools and the `status` argument, and the loopback bind guard.